Zapier's plugin for the Claude marketplace supports two modes of use, according to its listing. The first is running one-off actions, each carried out a single time. The second is building automations, which are made of triggers and actions. The listing states the choice in these words: "Run one-off actions or build automations with triggers and actions".